**Q: I belong to two organizations in Claude Console. When I sign in with the `ant` CLI, how does it know which one I mean?**

It asks you. Start the sign-in from your terminal:

```bash
ant auth login
```

The command opens your browser. On your first sign-in, anyone who belongs to more than one organization selects an organization, and since you have two, you'll see that step. After the organization, you choose a workspace. Someone with a single organization has no organization to pick and selects only the workspace. This CLI sign-in is the recommended way to authenticate to the Claude API for local development.